A platform engineer at a game studio is asked to host sandboxes for a build-triage agent on the studio's Kubernetes cluster. She has the `helm install` command ready for `cma-sandboxes`, Anthropic's chart that runs one Claude Managed Agents (beta) sandbox per session, and wants to know what must exist first.

The cluster itself needs three things:

- The Agent Sandbox controller, which on GKE is the Agent Sandbox add-on
- Nodes running gVisor
- A network plugin that enforces NetworkPolicy

Her own namespace needs three more:

- Labels for the Restricted Pod Security Standard
- A Secret containing the environment ID and the environment key
- A TLS certificate for the dispatcher, the chart component that polls for work and assigns pods

The install guide in the `anthropics/anthropic-cli` GitHub repository gives setup steps for each kind of cluster.